Someone turning a subagent into a skill plus tools needs a starting point for each. For every tool, that point is `templates/tool_spec.md`. For the skill, it is `templates/skill-template.md`, with `/skill-creator` available to produce a draft and check the result. Both templates are named in the fold step (step 3) of Anthropic's single-agent-loop-kit.